A meeting-notes startup sends all of its Claude requests through one workspace on Claude Platform. Some of its business customers turn out to be eligible for no-retention handling and others don't, and the team is unsure how to serve both from the same place.

On Claude Platform, zero data retention (ZDR) applies to a workspace. To offer ZDR to end customers (the startup's own customers) on the models that its terms with Anthropic cover, the startup separates requests into two groups, for example with one workspace for each:

| End customers | Data retention for their requests |
| --- | --- |
| Eligible | ZDR |
| Not eligible | Standard |

In practice, the team checks eligibility, marks the eligible customers, and moves their traffic to a workspace with ZDR. Requests from everyone who isn't eligible run in the other workspace under standard retention.